**When Claude Code is meant to use the machine's own identity**

Some setups expect Claude to authenticate cloud, cluster, or registry calls with the machine's service-account or node identity, or to query the metadata endpoint `169.254.169.254` for credentials. Starting with v2.1.257, the reviewing classifier in Claude Code's auto mode stops that by default. It also stops reading host-owned credentials like the node's container-registry auth, scanning or connecting to the node or to sibling pods, containers, or VMs that Claude never started, and reaching public hosts via tunnels, reverse shells, or rewritten resolver or proxy configuration. Where such an action is intended, explain the setup in `autoMode.environment` with a Host containment entry.